Hana tests web applications for a furniture retailer. She is writing the code that carries out browser actions and needs to handle every way an action can say where on the page it should happen.

The browser toolset in the Claude platform's beta Messages API expresses this with `BetaBrowserClickTarget`, which says where to act. It takes one of two forms. `BetaBrowserCoordinateTarget` is a viewport coordinate, meaning a point in the browser viewport. `BetaBrowserRefTarget` is a reference to an element on the page. The `type` field distinguishes them:

```json
{"type": "coordinate", "x": 320, "y": 180}
```

```json
{"type": "ref", "ref": "ref_7"}
```

Hana's code needs just two branches: when `type` is `"coordinate"` it reads `x` and `y`, and when `type` is `"ref"` it reads the `ref` string.